A developer who wants a Windows application to run video sessions, capture raw audio and video, share screens, record, or carry real-time communication through Zoom can use the C++ integration in the Zoom Video SDK for Windows. Claude's guidance on that SDK sits in a skill named `video-sdk/windows`, which ships inside the partner-built Zoom plugin in the `anthropics/knowledge-work-plugins` GitHub repository.